A user may remember what a Zoom meeting covered without knowing its meeting ID. For that case, the zoom-mcp skill in the partner-built Zoom plugin (part of Anthropic's knowledge-work-plugins repository) points Claude to a search by topic or time range. The search text goes in `q`, the date range goes in `from` and `to`, and a `page_size` parameter is also available. The Zoom MCP (Model Context Protocol) tool that takes these parameters is `search_meetings`, shown here looking for a budget review in early March 2026:

```text
search_meetings
  q: "budget review"
  from: "2026-03-01"
  to: "2026-03-06"
  page_size: 10
```